A developer about to join an investment team at Balyasny Asset Management wonders which model his new colleagues reach for when writing code, and whether they use it for everything. Chief AI Officer Charlie Flanagan addressed both points in an interview Anthropic published on September 17, 2026. At that time, he said, the firm's investment teams used Claude Fable 5 as their go-to frontier model for systematic and coding work. Teams also received guidance from the firm on when to use Fable versus other models, based on efficiency and cost. Flanagan described that adoption after explaining the firm's evaluation, in which Claude Fable 5 scored 89.4% versus 86.1% for the prior production model on the relevant subset of tasks.